`whiteboard_project:read` is a classic Zoom OAuth scope described as "View user's project information", while `whiteboard_project:read:admin` is described as "View account's project information". The classic scopes reference in the partner-built Zoom plugin for Claude gives both the same two APIs, Get a project and List all projects. Their descriptions differ in whose projects they refer to, a user's or the account's.